# Alarm, Timer, Event or Reminder? Choosing a Request for Claude on Android

Claude on Android connects with the device's system apps, so you can act straight from a conversation with no copy-paste. Besides drafting messages and emails and finding locations, it creates calendar events and sets alarms and timers. These time-related features work on all Claude plans, and the table shows which one fits which need.

| You need | Ask for | Example |
|---|---|---|
| An alert at a clock time | An alarm | "Set an alarm for 7 AM tomorrow." |
| A countdown | A timer | "Start a 20-minute timer for my workout." |
| An open slot or a look at your schedule | A calendar check | "What meetings do I have tomorrow?" |
| A repeating commitment | A recurring event | "Create a recurring workout session every Tuesday and Thursday at 6 AM." |
| A reminder | Not available on Android | Reminders are exclusive to Claude for iOS. |

**Alarms and timers.** Claude creates the alarm or starts the timer automatically. From then on the device's Clock app handles it, and notifications arrive as normal when the alarm goes off or the timer ends.

**Calendar.** Claude requests calendar access if it has not been granted. To check availability, it reads the calendar and identifies free slots. To create an event, it prepares the details and adds the event. Before asking for a change to an existing event, consider who owns it, because the ability to edit depends on your ownership of the event.

**Reminders.** Claude can't create or manage reminders on Android. If the goal is a prompt at a certain time, an alarm or a calendar event may serve instead.